A hobbyist building a video chat for his board-game club gets one working access token during testing and plans to paste it into the configuration file for good. That plan does not fit how the token is meant to work. The Video SDK environment variable reference in the Zoom plugin, a partner-built Claude plugin in Anthropic's knowledge-work-plugins repository, lists `VIDEO_SDK_TOKEN` / `VIDEO_SDK_JWT` apart from the standard `.env` keys, as runtime-only values. They are short-lived and generated server-side. The pieces that produce them are in the standard list: `ZOOM_VIDEO_SDK_SECRET`, kept on the server only, is used for token/signature generation, and `VIDEO_SDK_TOKEN_ENDPOINT` holds the URL that clients call to fetch a short-lived token. His client should request the token from that endpoint at runtime.